A product manager at a small travel-booking company is drawing up the engineering calendar for the last quarter of 2026. The company's itinerary assistant runs on an older Anthropic model, and she wants to know whether there is a hard date she has to plan around.

There is one. On September 30, 2026, Anthropic's changelog announced that Claude Sonnet 4.5 was deprecated and set its retirement on the Claude API for November 30, 2026. The entry reads: "Claude Sonnet 4.5 is deprecated and retires on the Claude API on November 30, 2026." The two dates mark different events: the deprecation was announced at the end of September, while the retirement falls two months later. Anthropic filed the entry under the Engineering department and the API account type. For her calendar, November 30, 2026 is the deadline by which the assistant must stop relying on Claude Sonnet 4.5.